# Design note: what changes for MCP tasks between the legacy and modern eras

A team moving an MCP server from the legacy protocol era (before the 2026-07-28 revision) to the modern era (as of that revision) will see more change in tasks than in any other feature. The MCP Inspector follows each era's rules, so its behavior shows what the server has to support.

| Concern | Legacy | Modern |
| - | - | - |
| Condition for the **Tasks** tab | Server advertises `capabilities.tasks` | Server advertises the extension `io.modelcontextprotocol/tasks` (SEP-2663) |
| Filling the list | `tasks/list` | No `tasks/list`; **Refresh** re-polls known handles |
| Polling | `tasks/get` | `tasks/get` only |
| Getting the result | Blocking `tasks/result` | Inlined in the completed task |

**Legacy flow.** The user turns on **Run as task** and runs a tool, and the task shows up in the Tasks tab. The Inspector fills that tab from `tasks/list`, checks progress through `tasks/get`, and retrieves the completed payload with a `tasks/result` call that blocks. The **Cancel** button sends `tasks/cancel`.

**Modern flow.** The client works only with handles it already knows about, because there is no listing method to ask. Once a task finishes, its result is inside the task itself, so the blocking fetch disappears. The full task object then carries `resultType: complete`.

**Input during a modern task.** A task that lacks information enters `input_required` and carries an embedded elicitation, which is a request for the user's input. The Inspector's web client presents it in the pending-request modal, the dialog that opens whenever a request waits on the user. The reply travels in `tasks/update` as `inputResponses`, after which the following poll completes.